**Worked example: writing one Zoom video frame to disk**

Suppose a bot built on the Zoom Meeting SDK must store a participant's video as raw frames for later processing. The meeting-bots guide in the Zoom plugin for Claude, a partner-built plugin in the anthropics/knowledge-work-plugins repository, shows the pattern.

The first step is to subscribe to that user's video. The bot obtains the renderer helper, sets the resolution, and passes the user ID together with a delegate object:

```cpp
auto* pVideoHelper = GetRawdataRendererHelper();
pVideoHelper->setRawDataResolution(ZoomSDKResolution_720P);
pVideoHelper->subscribe(userId, RAW_DATA_TYPE_VIDEO, new VideoRawDataDelegate());
```

The delegate subclasses `IZoomSDKRendererDelegate` and overrides `onRawDataFrameReceived`. Frames arrive in I420, a planar YUV 4:2:0 format with separate Y, U and V planes, and each frame reports its own dimensions.

```cpp
class VideoRawDataDelegate : public IZoomSDKRendererDelegate {
public:
    void onRawDataFrameReceived(YUVRawDataI420 *data) override {
        int width = data->GetStreamWidth();
        int height = data->GetStreamHeight();
        yuvFile.write(data->GetYBuffer(), width * height);
        yuvFile.write(data->GetUBuffer(), (width/2) * (height/2));
        yuvFile.write(data->GetVBuffer(), (width/2) * (height/2));
    }
};
```

Take a frame for which `GetStreamWidth()` returns 1280 and `GetStreamHeight()` returns 720. The Y write is 1280 × 720 = 921,600 bytes. The U write is 640 × 360 = 230,400 bytes, and the V write is the same size, so the frame adds 1,382,400 bytes to the file, in the order Y, U, V.

Saving raw YUV is the first of two options in the guide. The second converts the frame to OpenCV for real-time processing, which requires copying the planes into a contiguous buffer first.